Consider a Claude Managed Agents environment created in Python with the networking config below. Package managers and MCP servers are allowed, yet no hosts are named, so an agent's `web_search` and `web_fetch` calls come back without any page or search result.

```python
"networking": {"type": "limited", "allow_package_managers": True, "allow_mcp_servers": True}
```

To fix this, list the sites that the job needs, keeping in mind that the sandbox can reach every host you list. The place for that list is `allowed_hosts`.